**Recording where a deployment started**

So that later slash commands know which branch and commit are being deployed, a Claude Code workflow can save a tracking file at `.claude/deployment-state.local.md` with this YAML frontmatter:

```markdown
---
initialized: true
branch: $(git branch --show-current)
commit: $(git log -1 --format=%H)
timestamp: $(date -u +%Y-%m-%dT%H:%M:%SZ)
status: initialized
---
```

The command that creates it runs `git branch --show-current` and `git log -1 --format=%H` inline, with the tools `Write` and `Bash(git:*)` allowed. It is the deployment initialization command that opens the state-carrying workflow example in `advanced-workflows.md`, from Anthropic's plugin-dev command-development skill.